**Member data export as a requirement for Claude Desktop on 3P import**

Member data export is a claude.ai workspace setting that lets members export their own conversations. On Team and Enterprise workspaces it is off by default, and a workspace owner must enable it before members can import that workspace's history into Claude Desktop on third-party (3P). It can't be turned on in a HIPAA-ready organization. Personal claude.ai accounts can always export.